A podcast network's audience researcher has a BigQuery table in which each episode carries a list of topics and a nested record with several named fields. She wants to find episodes tagged with one topic, count the tags, and print them as a single line. The BigQuery reference in the sql-queries skill, from Anthropic's Data Analyst plugin, covers each step. `value IN UNNEST(array_column)` tests for the topic, `ARRAY_LENGTH` counts the tags, and `ARRAY_TO_STRING` joins the array into a string. The opposite operation, `SPLIT`, returns an ARRAY. The reference also lists `ARRAY_AGG` and `UNNEST` on their own. The nested record is a struct, and a dot reads its fields.

```sql
ARRAY_AGG(column)
UNNEST(array_column)
ARRAY_LENGTH(array_column)
value IN UNNEST(array_column)

SPLIT(str, delimiter)  -- returns ARRAY
ARRAY_TO_STRING(array, delimiter)

struct_column.field_name
```